**Q: How much context belongs in the prompt of a troubleshooting case? I'm testing an agent built with the Claude API that repairs broken builds and has access to the repo.**

Include what a user would plausibly report, and stop there. The rule for agentic cases that ask for a diagnosis or a fix is "symptom, not investigation." A realistic prompt might say that the build was fine yesterday and fails today. The agent then has to fetch the rest on its own, such as the logs, the failing test and the file at fault. When auditing each case, ask how much of the investigation the prompt already hands over, since any part given away is a part the eval no longer tests.